# How to write a safe `navigate` handler for Claude's browser use tool (Python)

With the browser use tool (`browser_toolset_20260801` in the Messages API), your executor, meaning the code that runs Claude's calls against your browser, handles the `navigate` member tool. The API doesn't filter the URLs Claude opens, so refusing a bad one is the executor's job.

**1. Read the input.** A member call's `input` is exactly the parameters listed for that member. For `navigate` these are `url` and an optional `tab_id`, and an omitted `tab_id` means the active tab.

**2. Validate the URL.** Let the history keywords through, add `https://` when no scheme is present, then parse the result.

```python
from urllib.parse import urlsplit

HISTORY = {"back", "forward", "reload"}

def check_url(url):
    url = url.strip()
    if url in HISTORY:
        return url
    if not urlsplit(url).scheme:
        url = "https://" + url
    scheme = urlsplit(url).scheme
    if scheme not in ("http", "https"):
        raise ValueError(f"Error: scheme {scheme} is not allowed.")
    return url
```

Convert the exception into an error result (`is_error: true`). This refuses `javascript:`, `file:`, `data:`, `chrome:`, and every other scheme. Use a URL parser for the test, not a string prefix comparison.

**3. Restrict hosts in two places.** Enforce a domain allowlist at the network layer, and check it again in this handler after redirects, since the final host can differ from the requested one. Block loopback, link-local, and private address ranges unless the task needs them.

**4. Validate other members too.** Input bounds and output conventions for each member are told to Claude, but the API doesn't enforce them. Your executor applies them itself, including checking coordinates against your viewport.